# Troubleshooting Claude's Microsoft 365 connector as an administrator

**The connector's app isn't visible in Microsoft Entra.**
Two apps belong to the connector under **Enterprise applications** in the Microsoft Entra admin center: **M365 MCP Server for Claude** and **M365 MCP Client for Claude**. When the server app doesn't show, remove the application type filter.

**Members see "Failed to call tool".**
A tool can fail with an error like this after an Entra administrator revokes a Microsoft permission that it needs. If the revoke was intentional and you are on a Team or Enterprise plan, set that tool to **Blocked** in Claude as well, which keeps Claude from trying it.

**A test draft never appears in Outlook.**
With write tools on (the tools that let Claude change content), the request "Draft an email to myself, but don't send it" should leave a draft in Outlook. On Team and Enterprise plans, respond to a failure here, or to a failed request for a known SharePoint document, by checking the permissions your tenant has approved. Select **Test permissions** in the connector's details under **Organization settings > Connectors**.

**The connector refuses a file or an email.**
Sensitivity label blocking, available on Enterprise plans with some exceptions, may be on. It refuses Outlook email and Word, Excel, PowerPoint, PDF, and MP4 files in SharePoint and OneDrive that have one of the chosen Microsoft Purview labels. It also refuses items it checks when their label can't be determined.

**Claude read a file that has a blocked label.**
Claude can still read a labeled file if Microsoft reports no label for it.